**Q: I use Skills on the Claude API, so my `container` parameter already holds a skills list. How do I also reuse the same code execution container on follow-up requests?**

Send `container` as an object that carries both values: `container={"id": <id>, "skills": [...]}`. The `id` is the last `container.id` you received, which identifies the code execution sandbox, and `skills` is your Skills list. In the Python SDK, with those values in `container_id` and `skills`:

```python
response = client.messages.create(
    model="claude-opus-5-6", max_tokens=16000, messages=messages, tools=tools,
    container={"id": container_id, "skills": skills},
)
```

In a manual loop, use this form on every later request. A resumed `pause_turn` request without the ID runs in a new container, and files written before the pause are lost.